etoro, the social trading and investing platform, did much of its 2026 product work with Claude, according to Anthropic's case study. That year the company rebuilt its mobile app and built a new desktop platform for active traders, both largely with Claude. It then applied the same way of working to two further areas: its internal agents and its brand.